A finance dashboard lets Claude write code that pulls ledger figures through a custom tool. Some pulls are slow, so the developer considers replying with an in-progress placeholder, as the app does for its background forecasting job.

That reply doesn't fit here. With programmatic tool calling in the Claude Messages API, a `tool_use` block whose `caller` field names code execution is a call made by Claude's code. Async tools don't extend to such calls, so each one needs a final result.

The dashboard inspects `caller` on each `tool_use` block. When the field names code execution, the app finishes the ledger pull and returns the final figures. If the forecasting job, a separate async call, completes in the meantime, its late result (one sent after the call's first result) can travel in that same message.